**In a Claude Code plugin id like `<name>@<origin>`, the name always comes from the plugin's manifest, right?**

Only for some origins. With `@inline` plugins (loaded for one session, for example via `--plugin-dir`) and `@skills-dir` plugins (saved under `~/.claude/skills/` or a project's `.claude/skills/`), `<name>` is indeed the `name` field in the manifest. A plugin installed from a marketplace is different: its `<name>` is the entry name in `marketplace.json`. A marketplace plugin therefore has two names that may not match. The entry name is what you write in `enabledPlugins` and what `claude plugin list` shows, while the manifest `name` is the namespace for the plugin's components.